`padding` is an optional field of the Claude Code `statusLine` setting. It adds extra horizontal spacing, measured in characters, to the status line content, and it defaults to `0`. The value comes on top of the interface's built-in spacing, so it controls relative indentation rather than the absolute distance from the terminal edge.

```json
{
  "statusLine": {
    "type": "command",
    "command": "~/.claude/statusline.sh",
    "padding": 2
  }
}
```